**Can't we do one big compliance push at launch, file the paperwork, and be finished with it?**

Anthropic's Founder's Playbook advises against that approach. Its guidance for Launch stage founders is to build the compliance workstream into the development cycle instead of running it as a one-time project. The reason it gives is that compliance documentation needs to be continually maintained and updated, so a set of documents produced once does not finish the job. An initial assessment still has a place: the playbook recommends starting with a Claude Code scan against the frameworks your target market requires. After that, compliance continues as part of regular development work.